Two servers at a print shop run the connection between Claude and the job-queue tools, while forty staff laptops share the same decrypting gateway. A colleague's draft rule skips decryption for the tunnel's destinations with the source field set to "any".

The rule has the right idea and the wrong scope. When a forward proxy intercepts TLS, an MCP tunnel in Claude Enterprise can have its tunnel client exempted. The exemption covers two hostnames: `elm.relay.anthropic.com` and `maple.relay.anthropic.com`.

The source field should hold only the egress addresses of the tunnel stack, which here means the two servers. With that limit, inspection and Tenant Restrictions (network-level access control) still cover the laptops and other machines. If the shop uses Tenant Restrictions, `api.anthropic.com` stays under interception.